**What am I looking at when I stream a multi-agent session?**

*I expected the event stream of my Claude Managed Agents team to show every page each worker reads. What does it represent, and how do I spot the workers in it?*

In a Managed Agents multiagent session (beta), the session-level stream is the orchestrator's primary thread, which gives a condensed view of the whole run. Each worker researches in its own session thread, and those threads appear in the stream as delegation traffic. Three event types mark it:

- `session.thread_created` fires when a worker is spawned.
- `agent.thread_message_sent` fires when the orchestrator hands a worker a sub-question.
- `agent.thread_message_received` fires when the worker's findings come back.

In a web-research team, the sent messages are small briefs and the received ones are distilled summaries. The fetched pages stay in the workers' contexts.